Two days after a database restore, a seed-catalog company's developer wants to switch cleanup of idle working folders back on. It's too early if the normal limit is longer than that.

On self-hosted Claude Managed Agents, the temporary workspace retention of `0` remains until the usual limit has elapsed, counted from the restore. Some older releases add a second condition: wait for the next upgrade too.

Once the value returns, sessions that have been idle for longer than the limit lose `/workspace`. The developer therefore first resets the idle time of such sessions that were unpaused.

The noted value then goes into the files of the release running at that time. With nothing noted, the developer removes `CMA_SANDBOX_WORKSPACE_KEEP` from `.env` so that the default applies. On Kubernetes, `dispatcher.retentionDays` stays as it is, because `0` is the default there.